"Select all" in Recents was improved for third-party (3P) deployments in Claude Desktop v20.10192.0, released 2026-12-29. After a search, it took fewer chats that only nearly matched the search terms. It could still take some, for example with a search for "§ 6" or "5 %", so users were advised to check the list before deleting.